`@zoom/videosdk-zoom-ui-toolkit` is the npm package for the web version of the Zoom Video SDK UI Toolkit, the pre-built video chat interface for Zoom Video SDK. It is installed with this command:

```bash
npm install @zoom/videosdk-zoom-ui-toolkit --save
```

The reference in the partner-built Zoom plugin for Claude then imports the module under the name `uitoolkit` and brings in the stylesheet on a second line:

```javascript
import uitoolkit from "@zoom/videosdk-zoom-ui-toolkit";
import "@zoom/videosdk-ui-toolkit/dist/videosdk-zoom-ui-toolkit.css";
```